How much can a "read-only" teammate see? A product manager for a running-coach app asks for access to review what the agent has noted about training plans and how those notes changed over time. The notes are memories in a memory store on Claude Platform on AWS, and one AWS IAM action opens all of it: `aws-external-anthropic:GetMemoryStore`.

It authorizes reading three things:

- store metadata, at `GET /v1/memory_stores/{id}`
- all memories, under `/v1/memory_stores/{id}/memories`
- memory version history, under `/v1/memory_stores/{id}/memory_versions`

A custom policy may be unnecessary. The `AnthropicReadOnlyAccess`, `AnthropicInferenceAccess` and `AnthropicLimitedAccess` managed policies each carry a `Get*` wildcard that includes `GetMemoryStore`. Attaching `AnthropicReadOnlyAccess` answers the manager's request. It also means that any principal already holding one of those three policies can read memory contents and earlier versions, not just metadata.